A developer at a board-game café chain keeps a spreadsheet of every platform feature that the table-booking agent touches. One row, for the model reasoning between its lookups, still has empty cells for release status and data handling.

The Claude Platform feature in that row is interleaved thinking. Its status depends on the model: it is offered on select models, either as available or as a beta. On the Claude API, for example, Claude Opus 5.6 has it available. Claude Opus 4.5 and Claude Haiku 4.5 have it in beta, and only with the deprecated extended thinking.

For data handling, interleaved thinking is eligible for zero data retention, although restrictions apply to Covered Models. It is eligible for HIPAA readiness as well. The endpoint that these entries apply to is `/v1/messages`.